The m5-onboard skill belongs to the cwc-makers plugin in Anthropic's claude-plugins-official repository and provisions M5Stack ESP32 devices such as the Cardputer-Adv. According to the skill, the device is ready to use on its own once the `m5-onboard go` run finishes at the `DONE` banner. Power is controlled by a slide switch on the right edge of the Cardputer-Adv, and the same switch turns it on and off. When unplugged, the board runs from its internal LiPo battery, which charges over USB-C.